A genealogy site's engineering dashboard writes Claude Code numbers into a dictionary keyed by email, each row overwriting the last. One developer who worked in both `vscode` and `tmux` shows only part of his day.

In the Claude Code Analytics API (Admin API), a record describes one combination of dimension values: `terminal_type`, `customer_type`, `subscription_type` and `is_remote`. An actor, meaning a user or an API key, can therefore appear several times for one date. Daily totals come from grouping by `actor` and adding. In Python, with `records` holding every page's `data` entries:

```python
from collections import Counter

sessions = Counter()
for r in records:
    a = r["actor"]
    key = (a["type"], a.get("email_address") or a.get("api_key_name"))
    sessions[key] += r["core_metrics"]["num_sessions"]
```

The same summing applies to lines of code, commits, pull requests and estimated costs.